Part revision, routings and BOMs (bills of materials), and contacts are inputs that the Claude for Manufacturing plugin does not obtain from Infor M3. Revision is not on the item record, so it comes from wherever the profile's `### ERP scope` says it lives: the item-ID suffix or the drawing. Routings and BOMs are not exposed by the M3 server and come from the routing or BOM export, as for a NetSuite account without routings licensed. Customer and supplier contacts are absent from the search output and come from documents or are asked for.